**How a new connector can overwrite an old one**

Adding `Ticket_Desk` at a level of Claude for Government that already has `ticket_desk` does not produce two connectors. The newer link to the MCP (Model Context Protocol) server takes the place of the older one, and the older tool policy goes with it, because capitalization doesn't make the two distinct. Capitals do matter for display, since members see them in Claude Desktop as typed. The field involved is the connector's **Name**, which accepts hyphens, underscores, digits, and upper- or lowercase a to z, and nothing else.